Tools are what make Claude Code agentic. Lacking them, Claude can only respond with text. Equipped with them, it can read code, edit files, run commands, search the web, and interact with external services. Every use of a tool returns information that feeds back into the agentic loop, Claude Code's cycle of gathering context, acting and verifying, and that information shapes the decision Claude makes next.